**Lab exercise: scoring comments by risk with Claude and checking the results (Python SDK)**

*Goal.* Grade a set of user comments with Claude, route them by risk, and measure accuracy.

*Background.* Content moderation assigns each message to a class, which makes it a classification problem. The classes need not be just "allow" and "block". With several risk levels, you control how aggressively the system acts.

*Step 1.* Write `assessment_prompt` so that it contains the comment and your unsafe categories (the content types you disallow) and asks for a JSON verdict. Have Claude pick a level from its confidence that the comment should be moderated under those categories: 0 for no risk, 1 for low, 2 for medium and 3 for high. Anthropic's `assess_risk_level(message, unsafe_categories)` example uses this scale.

*Step 2.* Send the prompt as a single user message and parse the reply. The example selects a Haiku model to lower costs and caps the response at 200 tokens.

```python
import json
import anthropic

client = anthropic.Anthropic()

def get_assessment(assessment_prompt):
    response = client.messages.create(
        model="claude-haiku-4-5-20251001",
        max_tokens=200,
        messages=[{"role": "user", "content": assessment_prompt}],
    )
    text_block = next(block for block in response.content if block.type == "text")
    return json.loads(text_block.text)
```

The `next(...)` expression finds the first text block, and `json.loads` converts its text into the assessment.

*Step 3.* Attach an action to each level. One policy blocks level 3 queries automatically and flags a user for human review after many level 2 queries.

*Step 4.* Determine accuracy with the techniques in the Claude Cookbook's classification recipe, which apply to moderation as they do to other classification tasks. Test on content that should be flagged, content that should pass, and edge cases such as the metaphor "The main actor really killed it!"